A property-management firm runs two agents: one summarizes the codebase for new hires, the other patches bugs and sends the fixes upstream. While creating GitHub credentials for them, the developer wonders which permission each needs.

Both agents mount the repo through a Claude Managed Agents `github_repository` resource, whose `authorization_token` is a GitHub Personal Access Token (PAT). For fine-grained PATs, two levels matter:

- `Contents: Read` allows cloning only.
- `Contents: Read and write` allows pushing changes and creating pull requests.

The summarizing agent gets by with `Contents: Read`. The patching agent needs `Contents: Read and write`, since a read-only token lets it clone but not push. For pull requests, the write permission isn't the whole setup: the repository resource gives filesystem and git access only, so the agent also needs GitHub MCP server access to open them.